**Q: I've been assuming I need to follow every child thread's stream to know when it's working or waiting. Is that really required with Claude Managed Agents on Amazon Bedrock?**

No, the primary stream gets those updates too. In the beta Managed Agents API on Amazon Bedrock, `session.thread_status_running` reports that a session thread has begun executing, and `session.thread_status_idle` reports that a thread has yielded and is awaiting input. Each event is emitted on the thread's own stream, and for child threads it is also cross-posted to the primary stream. These events describe a single thread, while `session.status_running` and `session.status_idle` describe the session itself.